# How to re-sync your organization's plugin marketplace on claude.ai

Use this procedure on a Team or Enterprise plan when your organization distributes its own plugin through organization settings on claude.ai and you want members to have the latest version now. A marketplace here is the Git repository you added in organization settings, with a `.claude-plugin/marketplace.json` file listing its plugins. **Re-sync** is an action for an Owner.

**Before you start.** Confirm that the change is on the repository's default branch. Organization sync reads that branch, and members receive a new version only once the marketplace has synced. Work that sits on a feature branch won't be picked up.

1. Go to **Organization settings > Plugins & skills > Marketplaces** at https://claude.ai/admin-settings/skills?tab=marketplaces. Some organizations see **Policy** listed as its own page in organization settings. If yours does, open **Marketplaces** instead.
2. Find the row for your marketplace and open its menu.
3. Select **Re-sync**. If the menu offers **Check for updates** in its place, select that.
4. If the message **You synced recently** appears, note the number of seconds it gives, wait that long, and select **Re-sync** or **Check for updates** once more.

**What this does.** The marketplace syncs at that moment, and members get whatever version the default branch holds. No further push is needed to trigger it.

**Check the plugin is present.** As a member, open **Customize > Plugins** on claude.ai, or **Plugins** if the sidebar shows that, and look for the plugin in the list.